Key Themes is the part of the `/research-synthesis` output template, in Anthropic's Design plugin (repository anthropics/knowledge-work-plugins), where each theme is written up in four parts: Prevalence, Summary, Supporting Evidence and Implication. Quotes are attributed to participants by number. The format is:

```markdown
#### Theme 1: [Name]
**Prevalence:** [X of Y participants]
**Summary:** [What this theme is about]
**Supporting Evidence:**
- "[Quote]" — P[X]
- "[Quote]" — P[X]
**Implication:** [What this means for the product]
```